"I gave that role everything," said Helen, who administers an Enterprise organization for a design agency. Her custom role for senior developers used the **All generally available** option, yet they couldn't use the feature where Claude takes their tasks in one conversation and runs a thread for each.

That feature is Projects, and Projects are in beta. A custom role that uses **All generally available** therefore also needs the **Projects** permission turned on in that role. Helen went to **Organization settings > Roles** (claude.ai/admin-settings/roles), opened the role, and switched on **Projects** in the Chat section. It is one of the six permissions that a member on a custom role needs to use Projects.